No single packaging style covers Anthropic's functions for converting Model Context Protocol (MCP) types to Claude API types, known as the client-side MCP helpers. A team that works in several languages looks in a different place for each SDK:

| SDK | Form | Version floor | Name |
| --- | --- | --- | --- |
| Java | Separate artifact | Java 17 | `anthropic-java-mcp` |
| Python | Extra | Python 3.10 | `mcp` |

The other two common cases differ again: Go developers pull in the `mcp` subpackage, and C# developers add a separate package called `Anthropic.Mcp`.